**Q: Requests from Claude Tag hit our API with no token. I went through the allowed domains and none of them covers the host. Where next?**

Check whether the federated connection actually covers the request. A request also goes out with no token when the connection doesn't cover it and the channel's environment allows the host.

Open the connection and compare the failing request against its **Allowed hosts**, **Methods**, and **Path prefixes**. Federated connections are managed on the **Federated agent access** page, under **Claude Tag** in the admin settings sidebar, and changing one needs an organization Owner or an admin with full Claude Tag management permission.